Chasing unpaid invoices and paying for a purchase are different jobs, and the Claude Duet research preview handles them through different partner integrations. To find overdue invoices in a Stripe account and get reminder emails drafted for your approval, the one to use is the Stripe connector. To pay for something you have approved, the options are two wallets: Stripe's digital wallet, called Link, and Shopify's wallet, called Shop Pay. Although both come from Stripe, Link and the Stripe connector are separate integrations.